**How an outside-processing line gets a sourced price**

An outside-processing price on a quote can be traced to who bid it, when the bid arrived and who chose it. The `quote-build` skill takes the price from the awarded quantity break and cites five things: the supplier, `bid_ref`, `received_at`, `decided_by` and `decided_at`. It also hands the bid's production lead time to the date check. In Anthropic's claude-for-manufacturing plugin, the supplier-bid contract calls for this when a selection record covers that line's operation and reads `decision: award`.